**Q: Quick cheat sheet, please: every work poller option for self-hosted Claude Managed Agents, across SDKs.**

The work poller polls the environment's queue and hands you each claimed session. You create it with `work.poller()` in Python, `new WorkPoller()` in TypeScript or `environments.NewWorkPoller()` in Go. Managed Agents is in beta, and the poller has four options:

| Python | TypeScript | Go | Controls |
| --- | --- | --- | --- |
| `drain` | `drain` | `Drain` | Whether polling stops once the queue is empty |
| `block_ms` | `blockMs` | `BlockMs` | How long each poll waits, 1 to 999 milliseconds (default 999) |
| `reclaim_older_than_ms` | `reclaimOlderThanMs` | `ReclaimOlderThanMs` | The window after which claimed but unacknowledged items are reclaimed |
| `auto_stop` | `autoStop` | `AutoStop` | Whether the poller posts a stop signal after your loop body finishes with an item (default true) |

Only `drain` keeps the same spelling in Python and TypeScript.